**I'm using `updated_at` to detect changes to Claude API telemetry destinations. What bumps it and what doesn't?**

On a Claude API `TelemetryDestination` object, which describes an organization's OpenTelemetry destination, `updated_at` is the time of the last change to the destination's configuration or state.

Two kinds of change leave it alone. Changes to `delivery_health`, the record of recent delivery results, don't move it, and neither does adding or removing a single workspace on the destination's list.

An update that changes the workspace list does move it. So does any update that sets a header value, even when the value is the same as before. For change detection, that means `updated_at` can advance when an identical header value is re-sent, and it will miss single-workspace additions and removals.